A request to validate an external key has to say which key it means, and it does so in the URL path. The key's ID is placed there as a string with a maximum length of 2048. In the Claude API's Validate External Key endpoint (beta organization API), this single path parameter is named `external_key_id`, as seen in `/v1/organizations/external_keys/{external_key_id}/validate`.